Midway through a research job, an agent's operator may decide to adjust which MCP servers and tools the agent is set up with. As of May 19, 2026, that adjustment could be made on the session while it remained active, and it covered both the MCP server configuration and the tool configuration. The capability was part of Claude Managed Agents, which released it as support for updating the configurations associated with an active session.